Structured tool output in version 2026-07-28 of the Model Context Protocol (MCP) is not limited to JSON objects. Arrays, strings, numbers, booleans and null are equally valid values. The value has to match the tool's `outputSchema`, a JSON Schema for its output, whenever the tool declares one. Whatever its shape, the server returns it in the result field named `structuredContent`.

```json
"structuredContent": [
  { "id": "1", "name": "Alice", "email": "alice@example.com" }
]
```